Claude Skills need roughly 1-2 minutes to generate a simple 2-sheet Excel dashboard, by the estimate in the Claude Cookbook notebook "Claude Skills for financial applications" (October 15, 2025). The notebook, which sends beta requests to `claude-sonnet-5-5`, prints the same 1-2 minute generation time before creating its 4-slide executive PowerPoint presentation. The workbook uses the Excel Skill (`xlsx`) and the deck uses the PowerPoint Skill (`pptx`).